**Worked example: switching on terse mode in a cached Claude chat**

A chat application built with the Anthropic Python SDK has a long system prompt marked for prompt caching. Partway through a conversation, the application needs replies to become short.

Editing the top-level `system` parameter is the approach to avoid. Caching in the Claude API is a prefix match, so changing any byte in the prefix invalidates everything after it. The application instead appends a mid-conversation system message: an entry in `messages` whose role is `"system"`. The cached prefix survives, and the instruction comes with the operator's authority.

In the code, `MODEL_ID` names a model that supports the feature, `STABLE_SYSTEM` is the unchanged prompt, `history` holds earlier turns and `user_message` is the newest input.

```python
response = client.messages.create(
    model=MODEL_ID,  # must support mid-conversation system messages
    max_tokens=16000,
    system=[{"type": "text", "text": STABLE_SYSTEM, "cache_control": {"type": "ephemeral"}}],
    messages=history + [
        {"role": "user", "content": user_message},
        {"role": "system", "content": "Terse mode enabled - keep responses under 40 words."},
    ],
)

for block in response.content:
    if block.type == "text":
        print(block.text)
```

The placement is valid because the system entry comes right after a user message and closes the list. The call is the regular `client.messages.create`, and no beta header accompanies it.

The loop tests `.type` before touching `.text`, since `response.content` is a list of block objects that may include `ThinkingBlock` or `ToolUseBlock` as well as `TextBlock`.